# Beyond the stable surface: beta features and extra fields in the Anthropic Python SDK

The Anthropic Python SDK is typed around the documented Claude API. Two mechanisms reach past its everyday calls, one on the request side and one on the response side. They are independent, and a program can use either one alone.

## Opting in to a beta feature

Beta features give developers a chance to try new functionality and send early feedback. Turning one on has two parts. The call goes through the client's `beta` property, which exposes most beta API features (most, not all). The call also names the feature by its beta header, a string placed in the `betas` list when the message is created. For context editing, that string is `context-management-2025-06-27`:

```python
from anthropic import Anthropic

client = Anthropic()

response = client.beta.messages.create(
    model="claude-opus-5-6",
    max_tokens=1024,
    messages=[{"role": "user", "content": "Hello, Claude"}],
    betas=["context-management-2025-06-27"],
)
```

Compared with an ordinary `client.messages.create` call, the differences are `.beta` in the path and the `betas` argument.

## Reading what the types don't describe

Responses in this SDK are Pydantic models. When a response carries a property that the SDK doesn't document, the value remains available as an extra field on the model. There are two ways to get at it:

- **By name.** Attribute access works, as in `response.unknown_prop`, where `unknown_prop` stands for the property's actual name.
- **All together.** `response.model_extra` returns every extra field as a dict.

```python
print(response.model_extra)
```

The dict suits exploration, when the names aren't known in advance. Attribute access suits code that already knows which property it wants.